**Near-miss review: the wrong directory during a beta MCP tunnel replacement**

**Background.** A team was replacing a Claude Enterprise MCP tunnel marked "This is a beta tunnel" on a Docker Compose host. The old install and the new one, named `mcp-tunnel-3`, each had a directory on that host.

**What was caught.** An engineer typed the stop command in a shell still sitting in the new install's directory:

```bash
docker compose down
```

A colleague halted it before it ran. A removal command acts on the new install if it runs in that install's directory or names `mcp-tunnel-3`, so this would have stopped the replacement.

**A second finding.** It was also too early to stop the old install. The replacement's new domain gives every connector a new URL, and several members hadn't yet connected again. The old connectors are meant to stay until members have connected to the new ones that an Owner added. An Owner then removes, in **Organization settings > Connectors**, each custom connector aimed at the old domain, and stopping the old install follows that.

**Corrected procedure, for each install of the old tunnel.**

- Change to the old install's directory and run `docker compose down` there.
- Take the old install's renewal job out of the host's schedule.
- After the Owner archives the old tunnel, delete the old `data/` directory, giving its full path in a command that doesn't name `mcp-tunnel-3`.

On Helm, the matching credential cleanup is deleting the old Secret, which defaults to `mcp-tunnel` in the `mcp-tunnel` namespace.